Error text can be written by anyone who can send a request to a service, and an unattended agent that reads it could meet injected instructions. A session started by a webhook at 3am also has no one present to approve shell commands one by one. The answer in `managed-agents/sentry-autofix`, the Sentry autofix quickstart in anthropics/claude-quickstarts, is to let the shell run unapproved and make the pull request the point of review. It limits injection in four ways: the base branch has a ruleset, the host opens the pull request, the sandbox holds no credentials, and the environment has no route out.